Marco, who maintains a shared repository, wanted only his organization's approval rules to count for Claude Code, so he added a restriction key to the repository's `.claude/settings.json`. Teammates' own rules kept working.

The key he used, `allowManagedPermissionRulesOnly`, has Managed scope only. It belongs in the settings that the organization deploys, not in a user, project or local file. It's a Boolean, and an administrator turns it on in `managed-settings.json`:

```json
{
  "allowManagedPermissionRulesOnly": true
}
```

With `true`, Claude Code limits which permission rules (allow, ask and deny entries) from user, project, local and `--settings` files apply. The default is unset. Unset or `false`, Claude Code applies the rules from those files in addition to the managed ones, which is the behavior Marco was seeing.